A developer debugging a very long Claude Code refactoring session needs the complete request that went to the API. The copy in her log viewer is cut off at 60 KB, well before the messages she wants to read.

File mode solves this. She currently uses `OTEL_LOG_RAW_API_BODIES=1`, inline mode, which truncates at the content limit (60 KB by default). She switches the variable to the `file:<dir>` form, naming a directory of her choice:

```bash
export CLAUDE_CODE_ENABLE_TELEMETRY=1
export OTEL_LOGS_EXPORTER=otlp
export OTEL_LOG_RAW_API_BODIES=file:/tmp/claude-bodies
```

The OpenTelemetry event `claude_code.api_request_body` now emits `body_ref`, the absolute path to a `<dir>/<uuid>.request.json` file containing the untruncated request body. The inline `body` attribute isn't emitted in this mode, so any query she wrote against `body` has to read `body_ref` and open that file.